Writers at a small publishing house share drafts through a Model Context Protocol (MCP) server that Samuel built. He wants clients to know how recently each draft changed, and his prototype sends strings such as "Jan 12, 3 pm."

The right home for this is `lastModified`, an optional field of the `Annotations` type in the MCP 2026-07-28 schema. Annotations are hints that a client can use to inform how objects are used or displayed. `lastModified` holds the moment the resource was last modified, and it should be an ISO 8601 formatted string:

```json
{ "lastModified": "2025-01-12T15:00:58Z" }
```

Examples of suitable values are the last activity timestamp in an open file and the timestamp when the resource was attached. Samuel takes the last activity time of each open draft and formats it as ISO 8601.